**My JSON serializer writes `"tools": null` when there's nothing to send. Harmless on a Claude thread continue request, right?**

It breaks the request. In message threads, a beta feature of the Claude API (header `message-threads-2026-08-12`), `system` and `tools` are create-only fields. They belong on the request with `"thread": {"type": "create"}`, together with any `cache_control` breakpoints you place on them, and the thread keeps those values for later turns. If a continue request contains either key, the API returns a 400 error, and a `null` value counts as sending it. Configure the serializer to drop both keys entirely from any request whose `thread` type is `continue`. Send them again only when you make another create request, such as a replay of the full conversation.